**Q: The model in my agent has no way to open files. Does that rule out Agent Skills?**

No, you can use dedicated tool activation. Your agent registers a tool, for example `activate_skill`, that takes a skill name and returns that skill's content. The model picks a skill from the catalog of names and descriptions, calls the tool, and gets the instructions back.

Of the two patterns for model-driven activation, this one is required when the model can't read files directly, as in your case. When the model can read files, the tool becomes optional, because the model could open `SKILL.md` with its standard file-read tool. It is still useful there, for instance to enforce permissions or control what content is returned.